**Q: I was using the build-connector skill in Anthropic's Small Business plugin, and `ToolSearch` found nothing for our scheduling software. So no connector exists for it, correct?**

That conclusion goes too far. According to the skill's discovery file, `discovery.md`, `ToolSearch` only finds connectors that are already configured for the current session. A miss tells you the tool isn't set up in this session. It doesn't rule out a server that exists and simply hasn't been added yet. For that reason the file doesn't let Claude treat an empty result as final. Its next instruction is to search the MCP Registry, checking whether an MCP server for the tool exists anywhere in the open ecosystem, before moving on to Zapier.